`Git was not run: the repository's own git config sets <key>` is a Claude Code worktree creation error. The key it names points Git LFS at a program to run, for example `lfs.customtransfer.<name>.path` or `lfs.standalonetransferagent`. If you set it, move it to your global git config. If it's unfamiliar, remove it from the repository's git config, because a tool or checkout you don't trust may have written it. Retry after the key is gone from the repository's config.